Two beta features often meet in one Claude API request: having the API summarize old turns, and telling it how to treat thinking blocks that fail the preserved-thinking prefix check (a comparison with the conversation that produced them). Each has its own opt-in. Summarizing, called compaction, uses `compact-2026-09-04`. The setting for failed blocks, `thinking.block_binding.prefix_mismatch_behavior`, depends on a second header, `thinking-binding-controls-2026-08-01`. A Python program can define the pair once and hand it to each `client.beta.messages.create` call as `betas=BETAS`.

```python
BETAS = ["compact-2026-09-04", "thinking-binding-controls-2026-08-01"]
```